Opening a server-stored conversation and rebuilding a lost one both call for sending everything: the system prompt, all earlier messages and the current ones. One Python request shape handles both cases, shown here with `SYSTEM` as the system prompt, `history` as the application's own record and `new_messages` as this turn's input:

```python
client.beta.messages.create(
    model="claude-opus-5-6",
    max_tokens=16000,
    cache_control={"type": "ephemeral"},
    system=SYSTEM,
    messages=history + new_messages,
    thread={"type": "create"},
    betas=["message-threads-2026-08-12"],
)
```

On a first turn `history` is empty. This is the create request of message threads, a Messages API beta.